To the developer of a newsletter-drafting tool for nonprofits, clicking "accept" looks like harmless paperwork to clear before the real work of sorting clients into groups. All clients currently share the same workspaces, and the company has Legacy ZDR.

Acceptance changes things here. With Legacy ZDR, accepting the end-customer zero data retention (ZDR) terms in the Verification Portal turns on access with ZDR to the models that the terms cover. That access reaches every workspace without 30-day retention in the organizations that serve end customers. Because ZDR on those models may be offered only to eligible business customers, the developer should read Anthropic's guidance on separating eligible traffic before the admin accepts.

Claude Models on Google Cloud (Google managed) carries a similar risk: accepting can also give ZDR to a whole linked project, so check how to keep ZDR off a project first.